Brand Voice, the plugin that Tribe AI built for Claude Cowork to write content against a company's brand guidelines, has a stated limit on scope. Its README says: "Brand Voice currently works at the individual level — team-wide enforcement is coming soon." Enforcement across an entire team is therefore presented as planned, not as something the plugin already offers.